**Q: I'm on Microsoft Foundry. I assume downloading a Claude skill version uses `Authorization: Bearer` like the regular Claude API?**

Anthropic's Foundry example does it differently: the key goes in an `api-key` header. The host changes too, since the URL is built from your Foundry resource name and adds an `/anthropic` prefix before the endpoint path:

```bash
curl https://$ANTHROPIC_FOUNDRY_RESOURCE.services.ai.azure.com/anthropic/v1/skills/$SKILL_ID/versions/$VERSION/content \
    -H 'anthropic-version: 2026-10-21' \
    -H "api-key: $ANTHROPIC_FOUNDRY_API_KEY"
```

This calls the beta Download Skill Version Content endpoint, which sends back a skill version's content as a zip archive. `ANTHROPIC_FOUNDRY_RESOURCE` is the resource, `ANTHROPIC_FOUNDRY_API_KEY` is the Foundry key, and `SKILL_ID` and `VERSION` identify the skill and its version ID.